**Troubleshooting a weak sprint retro draft in Claude Cowork**

Each entry pairs a problem in a retro or on-call handoff drafted by Claude Cowork with a fix.

**The retro is a list of tickets with no insight.** Ask for the reason behind each item, for instance "slipped with reasons." Requesting reasons forces synthesis.

**The draft covers everything and is too long to discuss.** Give it a length limit, such as "Keep each section to what's discussable in a 30-minute meeting." The limit prevents an exhaustive list and surfaces what is worth talking about.

**Slipped items have no explanation.** Check whether Slack is connected alongside Linear. The Linear connector reads the closed cycle, including what was planned, shipped and carried over and why, while the Slack connector pulls team and on-call channels for context the tickets miss. Tickets report what moved and Slack reports why, so the full story needs both.

**Toil in the handoff is a guess.** Add the optional PagerDuty connector. It lists every page in the rotation, which lets toil be counted instead of estimated.

**The format doesn't match past retros.** Keep the retro template, last sprint's retro and the running action-items list in one working folder. Claude reads the format from that folder and writes the retro and the handoff back beside the earlier documents.

**The structure or voice feels wrong.** Drop an example you like into the working folder, and Claude matches its structure and voice.

**You don't know where to start reviewing.** Add "flag anything you're not confident about" to the prompt, then check the flagged items first.